**Claude Code's Chrome integration: browser not responding**

Claude Code's Chrome integration lets Claude operate a browser through the Claude in Chrome extension. When Claude's browser commands stop working, there are three fixes to try in order. First, look in Chrome for a JavaScript dialog (an alert, confirm or prompt box) that is blocking the page, dismiss it, and tell Claude to continue. Second, ask Claude to create a new tab and try the task again. Third, restart the extension by disabling it and then re-enabling it in `chrome://extensions`.